Pointing the `ant` CLI at a self-hosted Claude Managed Agents server on Kubernetes calls for the server API key, which is stored base64-encoded in a Secret in the cluster. On an install whose server values file sets `earlierNames: true`, look up the earlier object and command names first. On a new install, this command fills `ANTHROPIC_API_KEY` from `CMA_SERVER__API_KEY` in `cma-server-keys`:

```bash
export ANTHROPIC_API_KEY=$(kubectl -n cma-server get secret cma-server-keys \
  -o jsonpath='{.data.CMA_SERVER__API_KEY}' | base64 -d)
```